A help desk technician at a hotel group gets a ticket: an events planner says she cannot ask for an integration that she wants to use with Claude. The technician suspects that an administrator shut off such asks, and he wants to confirm it.

In the beta Claude API, a blocked directory connector is one that members can no longer ask for, and the record of this is a Connector Request Block. Two endpoints read these blocks:

```
GET /v1/organizations/connector_request_blocks
GET /v1/organizations/connector_request_blocks/{directory_connector_id}
```

The first lists the organization's Connector Request Blocks with the most recently set first, which helps if the change happened lately. The second retrieves the organization's block for one directory connector. The technician uses the second when he knows the `directory_connector_id`, and scans the list from the top when he does not.